Support contacts, the setting that determines which members can open tickets with Anthropic's human support team, was scheduled to take effect on June 8, 2026 for all organizations on the Claude Enterprise plan. After that date, a user who isn't designated as a support contact can only access AI support.